**Q: I called `client.messages.parse()` with a Pydantic class in the Claude Python SDK. I assume I now dig the text out of the response and parse the JSON by hand?**

No manual parsing step is needed. When you use structured outputs (the Claude API feature that makes a response follow your JSON schema) through `client.messages.parse()` with an `output_format`, the parsed result is on `response.parsed_output`:

```python
from anthropic import Anthropic
from pydantic import BaseModel

client = Anthropic()


class Review(BaseModel):
    sentiment: str
    tags: list[str]


response = client.messages.parse(
    model="claude-opus-5-6",
    max_tokens=1024,
    output_format=Review,
    messages=[{"role": "user", "content": "Classify this feedback: Setup was easy."}],
)

print(response.parsed_output)
```

Here `Review` is the schema sent with the request, and the final line prints the structured result for that piece of feedback.